Once a PDF has been uploaded to the Claude Files API, a Ruby program shows it to Claude by ID. The ID comes from `file.id`, where `file` is the result of `client.files.upload` in the Anthropic Ruby SDK (1.64.0 or later, out of beta). It goes into the `file_id` key of a source whose type is `"file"`, and that source sits in a block of type `"document"` within the message content:

```ruby
content: [
  { type: "document", source: { type: "file", file_id: file.id } }
]
```